**Questions and answers: how cash-flow-snapshot handles missing data**

*Why does every forecast list its inputs?*
The cash-flow-snapshot skill, from Anthropic's small-business plugin, tells Claude always to say what a forecast was built from. Owners carry these forecasts to lenders, and a line such as "based on QuickBooks and Shopify payouts through Jul 27" makes one defensible.

*What happens when a connected system returns nothing?*
It is reported by name as unavailable, and no number is invented to fill the gap. The skill holds that this list of missing inputs matters more than the list of those used. An owner who knows what is absent can weigh the result, whereas one who does not will trust it completely.

*What if Shopify payouts cannot be read?*
That can occur because the Shopify connector's scopes leave out Shopify Payments, so orders succeed while payout reads fail. Claude is to ask the owner for the payout schedule (daily, weekly, the lag in days) and record in the Sources line that the timing was owner-supplied. The settlement lag is never to be inferred from order dates or borrowed from another store.

*Does Zoho Books need a disclosure too?*
Yes. With no bill object and no cash-flow report available from Zoho Books, recurring fixed costs are taken from the owner or from recurring expenses. The forecast rests on invoice due dates and purchase-order expected dates instead of a ledger projection, and the sources line states this.

*Do the added ledger, Shopify and Ramp inputs alter the rest of the output?*
No. Each customer's historical payment variance still determines the confidence bands, and a risk flag still identifies a specific customer, amount and number of days overdue. An owner working from a CSV export remains fully supported and receives the same forecast.